**Which Zoom products can a General App plug into? Is it more than meetings?**

It is considerably more. A General App, the modular app type on Zoom Marketplace, can interact with eleven Zoom products: Meetings, Webinars, Rooms, Phone, Team Chat, Contact Center, Whiteboard, Virtual Agent, Events, Mail and Workflows. The App Types reference in the partner-built Zoom plugin for Claude calls these surfaces, meaning product contexts. Surfaces are one of the things you configure on a General App, where you pick what you need, so an app concerned with chat messages would look to the Team Chat surface.